**An internal MCP server without OAuth**

Suppose a team runs an internal documentation server over MCP that accepts calls with no OAuth requirement. That server doesn't qualify for exposure yet, even if its transport is right. It needs to require OAuth, to communicate over the Streamable HTTP transport, and to stay inside the limits for MCP servers. Meeting two of the three is not enough, because the full set is what a Claude Enterprise MCP tunnel demands of the servers behind it.